Roughly one in ten is the threshold for repairing an eval's grader before comparing models: if a larger share of sampled failures turn out on reading to look like grading mistakes, the fix comes first. Skipping it means a sweep across models and parameters partly reflects which model fits the grader's blind spots. The rule is from the eval-audit-and-sweep skill in Anthropic's "Picking the Right Model" workshop, whose `audit.md` adds that in many evals a surprising fraction of "failures" are correct answers the grader did not recognise. The check is named "Spot-check the failures."